**After a refactor, my Java code dies with `IllegalStateException` on the `.build()` line, before anything goes to Claude. What triggers that?**

In the Anthropic Java SDK, a builder's `build()` method throws an `IllegalStateException` by default when a required body parameter or property hasn't been set. Check whether the refactor dropped one of the builder calls that filled a required value.

If leaving the value out is intentional, pass `JsonMissing.of()` (from `com.anthropic.core.JsonMissing`) to that parameter's builder method, as in `.messages(JsonMissing.of())`. That forces the omission. It works for only some required parameters, though. On a Messages request, `create()` and `createStreaming()` throw an exception if `model` or `maxTokens` is omitted, and `createStreaming()` also throws one if `messages` is omitted.